**Does Anthropic's TypeScript SDK let me manage my organization's external storage entries from code? I need to make one, look it up later, maybe change it, and get the full list.**

Yes, through the beta resource `client.beta.organization.externalStorage`. Three of the calls you need return a `BetaExternalStorage`: `create({ ...params })` sends POST /v1/organizations/external_storage, `retrieve(externalStorageID, { ...params })` sends GET /v1/organizations/external_storage/{external_storage_id}, and `update(externalStorageID, { ...params })` sends POST /v1/organizations/external_storage/{external_storage_id}. For the list, `list({ ...params })` sends GET /v1/organizations/external_storage and returns a `BetaExternalStoragesPageCursor`.

```ts
const storage = client.beta.organization.externalStorage;

const created = await storage.create({ ...params });
const found = await storage.retrieve(externalStorageID, { ...params });
const page = await storage.list({ ...params });
```

The property name is singular (`externalStorage`), while the page type uses the plural "Storages".